A platform engineer at a media company generates the request headers for his trace gateway from a template. The output has grown long, contains both `X-Team` and `x-team`, and has a token that was pasted with a trailing space.

Before he sends it as the `headers` map of a Claude API telemetry destination (an OpenTelemetry endpoint created with `POST /v1/organizations/telemetry_destinations`), it has to fit these limits:

- There can be at most 20 headers.
- Each name is at most 128 characters, and two names can't differ only in case.
- Each value is printable ASCII, at most 4,096 characters, and can't begin or end with a space.
- Names and values together are at most 16,384 bytes.

He therefore removes one of the two team headers and trims the token. He also checks the total, because four values of 4,096 characters plus their names already exceed 16,384 bytes.